**A coworker said only the Claude Mythos models come with a mandatory retention period. True?**

No, the list is longer. Anthropic designates seven models as Covered Models: Claude Mythos 5, 5.1 and 5.2, Claude Fable 5, 5.1 and 5.2, and Claude Opus 5.6. Each of them requires 30-day data retention unless your organization qualifies to use it with zero data retention.

Whether you need to do anything depends on how your organization is set up. A Claude API organization on standard data retention already meets the 30-day requirement, so no retention change is needed there. The requirement takes extra work mainly for organizations with a zero data retention arrangement.